A sales manager met a buyer at a trade show last month and wants that buyer's first job, even though it is marginal. He worries that an automated review will decline the request before he can explain why it matters.

Claude for Manufacturing's `customer-inquiry-intake` skill tells Claude never to assert a no-bid as a decision. A no-bid is the advice not to quote a job, and in this skill it remains a recommendation. The stated reason is limited knowledge: the skill does not know about the relationship with the customer, the strategic reason for taking a marginal job, or that trade show conversation. In the words of its bid/no-bid reference, "It knows what is in the data, and the data is not all of it." A `no_bid` therefore reaches the estimator as reasoning that can be disputed.